The `cease-desist` skill in Anthropic's `ip-legal` plugin (repository `anthropics/claude-for-legal`) adds a step for users who are not lawyers. Before the pre-delivery gate clears, meaning the checkpoint that runs before a final cease-and-desist letter is written to disk, a non-lawyer user receives a one-page brief. The brief is meant for that user's conversation with an attorney.